**Q: We're moving to Claude Platform on AWS, and I assumed advisor support mirrors the Claude API. Can we keep using Claude Mythos 5.2 with it?**

Not there. AWS support for the advisor tool, where an executor model consults a higher-intelligence advisor model, includes no Claude Mythos models, although the Claude API does list them. On Claude Platform on AWS, the tool is in beta on both the Messages API and Managed Agents for these models:

- Claude Fable 5.2, Fable 5.1, Fable 5
- Claude Opus 5.6, Opus 5.5, Opus 5, Opus 4.8, Opus 4.7, Opus 4.6
- Claude Sonnet 5.6, Sonnet 5.5, Sonnet 5, Sonnet 4.6
- Claude Haiku 5.5, Haiku 4.5